An airline's rebooking assistant is scaling from two servers to six, and the developer has to tell the database team how many connections to expect.

The figure to start from is `store.pool_max_conns` (`CMA_STORE__POOL_MAX_CONNS`), which applies to a self-hosted Claude Managed Agents server with `store.backend: postgres`. It is the most database connections that one server's pool opens. The default is `24`, and the minimum is `4`. Because the limit is per server, six servers at the default allow up to 144 pool connections. Halving it looks like this:

```yaml
store:
  backend: postgres
  pool_max_conns: 12
```

Six pools of 12 come to 72. The value is an integer, which must be plain digits with no sign, leading zero, or underscore.